**Would a typo quietly return everything?**

Burned by another vendor, a developer at a bike-share operator worries that a mistyped filter name will be dropped and her usage report will count unfiltered data. She starts drafting a check to detect filter names that the server skipped.

With the Claude Compliance API that silent failure does not occur. A query parameter that the endpoint does not define is rejected rather than ignored: the call fails with a 400 `invalid_request_error` whose message begins `Unknown query parameter:` and names the culprit. Near misses, such as brackets in place of a dot or a missing `[]` suffix, also get a suggestion:

```text
Unknown query parameter: 'created_at[gte]'. Did you mean 'created_at.gte'?
```

Her report only needs to surface the 400. Resending the same request will not help; replace the name with one listed for that endpoint in the Compliance API reference.